Who looks at flagged cases once the data moves to our bucket? The question comes up at a car dealership software vendor, where an engineer assumed that attaching the Amazon S3 bucket through code would settle every related setting.

It doesn't settle one of them. Enterprise Frontier Safeguards (EFS), in beta, needs Anthropic Human Review off, and in the Admin API an attach alone doesn't turn it off. The request that attaches the customer-owned bucket should also set `inference_data_privacy.human_review` to type `disabled`. In Python, the value passed to `client.beta.organization.workspaces.update`, along with `betas=["efs-2026-10-01"]`, looks like this:

```python
inference_data_privacy = {
    "safeguards_storage": {
        "type": "external",
        "external_storage_id": "estrg_01SDCCSbTxrXDpWc1phhtcfK",
    },
    "human_review": {"type": "disabled"},
}
```

From then on, the vendor's own team reviews the workspace's Safety Cases, so the engineer arranges for someone to take on that work.